**I'm new to multi-model setups. My router starts chats on Claude Haiku 4.5 and sometimes hands them to Claude Haiku 5.5 midway. Should I strip anything out of the history first?**

No. When a router or a fallback moves a conversation from one model to another, keep sending the whole history in your Messages API requests. For the direction you describe, Claude Haiku 4.5 to Claude Haiku 5.5, the conversation's reasoning is kept across the switch. That result is specific to the direction. Going from Claude Haiku 5.5 to Claude Haiku 4.5, the API drops the Claude Haiku 5.5 thinking blocks (the content blocks that hold reasoning) without an error, because the older model can't read them.